**Task budgets show the model a countdown too. If my homemade budget counter is risky with Claude Sonnet 5.5, aren't they just as bad?**

Not from what has been observed. Task budgets, which are in beta, add a similar countdown, but they haven't been seen to make Claude Sonnet 5.5 misread a genuine user message as prompt injection.

Your own counter is the one to drop. In interactive sessions where users can type mid-turn, don't add a token or budget countdown after tool results, since a countdown added after every tool result can cause that misread. If the misread does appear while a task budget is set, try the session without one.